In a parking lot monitoring tool, Claude marks the empty spaces in camera stills. Boxes on the small preview frames line up perfectly, while boxes on the full-size frames bunch toward the upper left. The developer suspects that Claude is less accurate on large pictures.

The cause is resizing in the Claude API. Each model has image limits: a maximum long edge in pixels and a maximum number of visual tokens, the units in which an image's size is counted. An image within those limits is not resized, so returned coordinates match it directly. A larger image is downscaled first, and the coordinates describe the downscaled copy.

The previews need no correction. For the big frames, the developer works out the resized dimensions and converts each value with `x_original = x * original_width / resized_width`, and likewise for y.